A user who has enabled the sandbox in Claude Code may prefer a hard stop over a session that runs unsandboxed because the sandbox could not start. Version 2.1.83 of Anthropic's terminal coding tool made that choice available: Claude Code can exit with an error whenever an enabled sandbox fails to start. The setting that produces this behavior is `sandbox.failIfUnavailable`.